If the cases that guide edits to a Claude-powered app are also the cases that produce its score, a rising number can mislead the person doing the work. The improvement was shaped by looking at those exact examples. This trap, fooling yourself by tuning on the same cases you score on, is a key pitfall of eval hill-climbing. The `/claude-api hillclimb` workflow therefore counts the test-set change versus the starting point as its final number.